`SetupAdvancedBot()` is an example C++ function in the Windows Meeting SDK architecture guide of the Zoom plugin, a partner-built Claude plugin in Anthropic's knowledge-work-plugins GitHub repository. The guide uses it to show that real bots typically use multiple controllers, the objects through which each SDK feature is reached. The function combines five of them, covering audio, video, chat, participants and recording, and obtains each one from `meetingService`.

```cpp
IMeetingAudioController* audioCtrl = meetingService->GetMeetingAudioController();
IMeetingVideoController* videoCtrl = meetingService->GetMeetingVideoController();
IMeetingChatController* chatCtrl = meetingService->GetMeetingChatController();
IMeetingParticipantsController* participantsCtrl = meetingService->GetMeetingParticipantsController();
IMeetingRecordingController* recordingCtrl = meetingService->GetMeetingRecordingController();
```